**We collect OTEL traces from Claude Code. I assumed spans from commands it runs through Bash can't be linked to Claude Code's own trace. Is that still true?**

That assumption is out of date. According to the notes for Claude Code 2.1.97 (April 8, 2026) and 2.1.98 (April 9, 2026), subprocesses started by the Bash tool began inheriting a W3C `TRACEPARENT` environment variable. With it, spans from those child processes are correctly parented to Claude Code's trace tree. One condition applies: `TRACEPARENT` is passed to Bash tool subprocesses when OTEL (OpenTelemetry) tracing is enabled.